Whether a Claude Tag session can reach a private network address depends on where it runs. From an Anthropic-hosted environment it cannot, since private and internal addresses are blocked. For sessions on runners inside your own network, the proxy in front of them will connect to private address ranges while turning away requests for link-local and known cloud metadata addresses. That proxy is the self-hosted Agent Proxy.